**How per-message effort is expressed**

Per-message effort lives inside the conversation itself. In the Claude Messages API, a `system` message placed in the `messages` array sets the new effort level through a per-message `output_config`. Its advantage is that the prompt cache survives the change. Support is model-specific. Claude Sonnet 5.5 has it on supported platforms, with one restriction: under `thinking: {"type": "between_tools"}`, a per-message `output_config.effort` at a different level returns a 400 error, so varying effort by turn there requires adaptive thinking.